**A second feature that relies on the Calendar connection**

A Google Calendar connection in Claude serves more than the connector's calendar tools for viewing, creating, and updating events. Another feature draws on that same connection, and it does not work the way the Google Workspace connectors' privacy and data handling rules describe. That feature is Claude Meetings, which is in beta.